At `medium` effort and without subagents, Claude Fable 5.2 reached a mean F1 of 0.877 for $378 USD per run on Anthropic's internal defect-search benchmark, run on Claude Managed Agents before the model's release. F1 combines precision and recall, and one point is 0.01. The result was 5.0 points above Claude Opus 5.5 alone at `medium` (95% interval 3.6 to 6.3) for 1.9 times the cost. Against Claude Opus 5.5 alone at `high`, the lead was 2.7 points (1.5 to 3.8) for 1.6 times the cost.